**Worked example: an Okta user list built with the CrowdStrike Falcon Foundry plugin**

The marketplace listing for the CrowdStrike Falcon Foundry plugin, a Claude plugin for building apps on the CrowdStrike Falcon platform, offers this sample prompt:

```
Create a Falcon Foundry app with an Okta API integration. Share its listUsers endpoint with Falcon Fusion SOAR. Create a workflow to list users on demand, and a UI extension that displays the results.
```

The prompt asks for an Okta API integration, the sharing of its `listUsers` endpoint with Falcon Fusion SOAR, an on-demand workflow that lists users, and a UI extension that shows what comes back.

**Before work begins.** The plugin's skill router detects that a request is Foundry-related and loads the right skill ahead of any work by Claude.

**The five steps.** The listing describes what Claude does with such a prompt:

1. Claude breaks the request into capabilities.
2. It scaffolds each capability with the Foundry CLI.
3. It delegates the implementation to the appropriate skill.
4. It validates the manifest.
5. It deploys the app to the Falcon console.

**The formats involved.** The workflow in this example is for Falcon Fusion SOAR, and the plugin creates such workflows in YAML. For user interfaces, the plugin builds React or Vue pages with the Falcon Shoelace design system. The sample prompt does not ask for a serverless function, but the plugin also writes those, in Go or Python.